A 400 error that names `event_deltas` on a Claude Managed Agents (beta) stream request points to an unsupported value. The `event_deltas[]` query parameter selects which event types get live previews, and it accepts just two: `agent.message` and `agent.thinking`. Replace anything else with one of those. This Python SDK call passes an accepted value:

```python
with client.beta.sessions.events.stream(
    session.id, event_deltas=["agent.message"]
) as stream:
    for event in stream:
        print(event.type)
```